Fast mode on Claude Platform has documented rules for the case where a fallback happens, that is, where another model takes over a refused request. The rules state which speed a fallback attempt runs at. They also state what to set, given for each way of falling back. The two ways are server-side fallback, through the `fallbacks` request field, and client-side fallback, through middleware in the SDKs.